# Server-side fallbacks on message threads

The Claude Messages API has a beta feature called message threads (header `message-threads-2026-08-12`). A create request stores a conversation on the server for a short time, and later continue requests send only what is new. Server-side fallback, set through the `fallbacks` field, lets a different model write the response. The two features meet at one constraint: a thread keeps one model.

On the Claude API, the presence of `fallbacks` is decided for the whole thread. Either every request carries the field or no request does. Changing its value along the way is allowed, while adding it or dropping it produces a 400 with the code `thread_fingerprint_mismatch`.

A response written by a fallback model has a `fallback_message` entry in `usage.iterations`, and the thread does not store it. The application then has two ways forward:

- **Carry on with fallback enabled.** Send the entire conversation, with the fallback response and the next message, in a new create request, and keep the server-side fallback beta header. The SDK's thread helper takes this path.
- **Stay on the fallback model.** Open a new thread whose `model` is the one named in the `fallback_message` entry, and leave `fallbacks` out.

Two models add a caveat. On a thread that runs Claude Opus 5.6 or Claude Sonnet 5.6, the API might pass over the fallback models and return the refusal, and no error marks the skip. An application that needs those fallback models tried should send the full conversation with no `thread` field. If a tool runner drives the loop and uses a thread, turn the thread off there.